A product manager at a developer-tools company is drafting next year's roadmap. Her colleagues disagree about whether a new release from their model provider is routine maintenance or a reason to rethink features.

Cursor co-founder Michael Truell described how his AI coding platform sees it in a Q&A with Anthropic. He said that much of the capability to take action and handle whole tasks now arrives inside the models themselves, and so "each release is a moment where new things become possible in the product." He gave a recent case: over the 12 months before the interview, the models had become capable enough to do longer and longer range work, which he called "really consequential" for Cursor. The product manager brings this to the meeting as one founder's reason to treat model releases as product events.